The ToolUniverse integration, a desktop extension in the Claude Desktop App, gives Claude several chemical and drug databases. PubChem covers chemical structures and biological activities, DrugBank covers drugs and drug targets, ChEMBL covers bioactive drug-like small molecules, and ClinicalTrials.gov covers clinical trial information. FDA databases cover drug approval, prescribing information, adverse events, indications and contraindications, and drug interactions. ToolUniverse is not responsible for the accuracy, completeness, or continued availability of these third-party resources.